**Cookbook: four recipes for one Python `execute` override**

A driver for the browser toolset (in beta in Anthropic's Python and TypeScript SDKs) operates the browser for Claude. Overriding its `execute` method wraps every member call, where a member is one action such as `get_page_text`. This Python class extends a driver named `MyBrowser`, and `log` and `redact` are your own.

```python
import time


class ObservedBrowser(MyBrowser):
    def execute(self, context, name, input):
        started = time.monotonic()
        result = super().execute(context, name, input)
        elapsed_ms = (time.monotonic() - started) * 1000
        call_id = context.tool_use.id if context.tool_use else "-"
        log.info("%s %s %.0fms", call_id, name, elapsed_ms)
        return redact(result) if name == "get_page_text" else result
```

**Measure a call.** Read the clock on both sides of the parent call, then log the call ID, the member name and the milliseconds. TypeScript declares `protected override async execute(ctx, name, input)`, reads `performance.now()`, and gets the ID from `ctx.toolUse?.id ?? "-"`.

**Change a result.** The last line edits page text before Claude reads it. In TypeScript, store `const result = await super.execute(ctx, name, input)` and finish with `return name === "get_page_text" ? redact(result as string) : result`.

**Change an input.** Edit `input` above the `super().execute` line. Handle this recipe with care, because the SDK doesn't check the edited input again.

**Refuse a call.** Raise `ToolError` in Python, or throw it in TypeScript.

**Step shared by all four.** Any override of `execute` makes the SDK count every member as implemented, so Claude is offered each one that's on by default. Find the members that `MyBrowser` doesn't serve, and set each to `{"enabled": False}` in the `configs` constructor option before you use the class.